The `broker` value of `inferenceIdpAuthFlow` (Claude Desktop on 3P, since version 2.7032.0) runs the identity-provider sign-in through the operating system's Microsoft Entra broker. That broker is Web Account Manager on Windows and Company Portal on macOS, and the flow does not work on Linux. It can satisfy Conditional Access device and token-protection policies. `broker` needs Microsoft Entra ID, the redirect URIs added to the Entra ID application registration, and this `issuer` in `inferenceIdpOidc`:

```json
{
  "inferenceIdpAuthFlow": "broker",
  "inferenceIdpOidc": {
    "clientId": "<client-id>",
    "issuer": "https://login.microsoftonline.com/{tenant-id}/v2.0"
  }
}
```